A tutoring app keeps month-long conversations with students, and Devon, its developer, has been deleting the oldest turns by hand to keep requests manageable. Students then complain that the tutor forgot what they had covered.

The Claude API's beta Messages API (`POST /v1/messages`) defines a content block suited to this: `compaction`, a summary that stands in for the messages it summarizes. Besides `type: "compaction"`, the block has four fields. `content` is the summary text, or null when no summary was produced. `encrypted_content` is opaque metadata from prior compaction and can be null. `signature` is an optional signature over the summary. `tool_changes` is an optional array of tool additions and removals under the compact-2026-09-04 beta.

```json
{
  "type": "compaction",
  "content": "The student finished fractions and began ratios.",
  "encrypted_content": null
}
```

Devon stores the whole block, not just the summary text, because the opaque fields go back verbatim.